# Getting Claude's answer out of the terminal cleanly

Leila, a sysadmin, drags her mouse across Claude Code's output to grab shell scripts and often catches stray lines.

The `/copy [N]` command does this for her. Plain `/copy` copies the last assistant response to the clipboard. A number `N` selects the Nth-latest response, so this copies the second-to-last:

```
/copy 2
```

When the response contains code blocks or blockquotes, Claude Code shows an interactive picker. There she selects individual blocks or the full response, which lets her take just the script.

Much of her work happens on remote servers. Pressing `w` in the picker writes the selection to a file instead of the clipboard, which is useful over SSH. To save a script on a remote machine, Leila runs `/copy`, selects the code block, and presses `w`.